**`allowManagedHooksOnly` narrows `statusLine` and `fileSuggestion`**

Turning on `allowManagedHooksOnly` in Claude Code's managed settings changes where two other settings are read from. With the value `true`, Claude Code takes `statusLine` (the custom status line) and `fileSuggestion` (the custom file suggestion command) from managed settings only. A value in a user, project or local file is skipped without warning. If managed settings do not set the key, the status line is disabled, or `@` autocomplete falls back to the built-in file suggestion.